Managed Agents async tools should not be confused with the async tools of the Messages API; on Claude Platform these are distinct features. Under Claude Managed Agents, the server takes care of telling the model that a call is still in progress, and each call gets at most one result. Under the Messages API, that job falls to your own code, which reports to the model that the call is still running and sends the result later.